**Will my users get a pop-up asking whether to bring their old Claude Desktop work over when we move to the Enterprise Admin Console?**

No. When a Claude Desktop fleet moves to the Enterprise Admin Console and automatic import is turned on, the app copies each user's earlier work without asking them. Automatic import is controlled by the **Automatically import earlier third-party sessions** switch in the console. The copy happens on the same device where the work already lives, and its purpose is to make that work appear under your organization. Users don't approve or start anything, so whether the migration happens depends on how you set that switch.